**Signing key leak response for workload authorization grants**

The signing key in self-hosted Claude Managed Agents signs workload authorization grants (beta), and whoever holds it can sign as any agent. After a leak, the operator does two things. Right away, follow each leak rule from the agent identity issuer setup, where receivers include authorization servers. Then have each authorization server revoke your agents' tokens. Revocation has a limit, as revoked tokens can work until they expire.